For owners on Canva Pro or Teams, the canva-creator skill in Anthropic's small-business plugin never auto-selects a template; Claude always confirms the choice with the owner. The skill also never skips its slot-by-slot asset inventory, in which each slot of a template is matched with an available asset. The reason it gives is that multi-slot templates render placeholder landscapes when any slot is empty.